**Core claims of the session token**

`iss`, `sub`, `ccr:role`, `ccr:org_id`, `jti`, `iat` and `exp` are claims in the session token of a Claude Code self-hosted environment, which is in public beta on Team and Enterprise plans.

- `iss` is always `ccr`.
- `sub` is `ccr:session:<session_id>`.
- `ccr:role` is always `session_worker`.
- `ccr:org_id` is your Anthropic organization ID.
- `jti` uniquely identifies the token.
- `iat` and `exp` are Unix timestamps for issue and expiry.

The default lifetime is four hours and the maximum is eight.